**My NetworkPolicy for the Claude Code self-hosted Agent Proxy is wrong. Can I delete it for a few minutes while the proxy keeps serving, then put a new one in?**

No. To remove the policy, stop the proxy first, and apply a fixed policy before you start the proxy again. That order keeps the proxy's Kubernetes pod from running without its network limits, which restrict the listener to your runners and block ranges such as the cluster's API server addresses.

Removal often isn't needed: when a policy check fails, you can correct the saved manifest and apply it again with `kubectl apply`. If the proxy does go down, runners that register through it can't start and their API calls fail. An outage longer than a runner's lease can interrupt its sessions.